An oncologist has a patient who finished chemotherapy recently and has well-controlled HIV. He wonders how a newly drafted trial would handle someone like this.

In the clinical-trial-protocol skill from Anthropic's anthropics/healthcare repository, two exclusion categories in Section 5.2 apply. Under prior therapy, Claude writes 3-5 criteria covering a prior same or similar intervention, recent chemotherapy, targeted or investigational therapy with the washout (waiting period) specified, recent radiation to the target, recent major surgery, and recent immunotherapy or biologics. Under active infections, it writes 2-3 criteria covering HIV, or stating that controlled HIV is acceptable; active hepatitis B or C, with testing and controlled status specified; and active systemic infection requiring IV antibiotics. The patient's eligibility therefore depends on the washout length and the HIV choice that the particular protocol makes.